**The parallel-pull rule**

The parallel-pull rule in the report-builder skill of Anthropic's Small Business plugin requires every source call to go out in one batch. The skill's reasoning is that reports commonly touch four or five systems, and pulling from them one after another turns a thirty-second skill into a two-minute wait that owners will not sit through twice. Any failures are recorded internally and surfaced in the report appendix, never mid-stream.